Hoping to cut background traffic, an engineer on a comic-book cataloguing service proposes switching off note syncing on every Go worker. About half the sessions rely on saved collector preferences.

Claude Managed Agents (beta) does let a self-hosted `EnvironmentWorker` run with memory support disabled. Set the sync interval to `-1` in Go (`MemorySyncInterval`), `None` in Python (`memory_sync_interval`), or `null` in TypeScript (`memorySyncIntervalMs`). This is meant only for workers whose sessions attach no memory stores.

A disabled worker neither downloads nor syncs stores. A session that has stores attached runs without them, while its system prompt still describes them to the agent. The collector sessions must therefore stay on workers with memory support enabled. For those workers the interval is the setting to tune, since shorter intervals cost more memory store requests. The default is 15 seconds.